Platform status for parallel tool use, the capability through which Claude requests several tools in one response, is stable everywhere it is listed:

- Claude API
- Amazon Bedrock
- Amazon Bedrock (bedrock-runtime)
- Claude Platform on AWS
- Claude Models on Google Cloud (Anthropic managed)
- Claude Models on Google Cloud (Google managed)
- Microsoft Foundry

None of these seven listings marks parallel tool use as beta.